Reading a million cached tokens for $0.20, against $8 for a million tokens at the base input rate, is the saving that prompt caching gives on Claude Fable 5.2. The read rate is 2.5% of base input for this model. Writing content into the cache costs more than ordinary input, and the amount depends on the duration: Claude Fable 5.2 charges $16 per million tokens for the 1-hour cache write and $10 per million tokens for the 5-minute cache write.